An insurance-claims intake bot calls Claude through Amazon Bedrock (bedrock-runtime). Claimants describe incidents over many messages, and the developer wants the early account summarized with the latest answers kept exactly. Keep-tail compaction fits: the app sends only the older turns for summarizing, then places the returned block ahead of the recent turns.

On bedrock-runtime the feature is in beta and available through the InvokeModel API. The beta `compact-2026-09-04` goes in the request body, on both the compaction request and the request that continues from the summary. Model coverage is 16 of the 18 models that the Claude API lists. The two missing are Claude Mythos 5 and Claude Mythos Preview, so a bot on Claude Opus 5.6, Claude Fable 5.2, Claude Mythos 5.2 or Claude Sonnet 4.6 is covered.